Zero harness errors were recorded on 2026-10-09 when claude-opus-5 ran two reps of every task in the support-desk eval of anthropics/single-agent-loop-kit, between 13:50 and 14:06 UTC. The change under test was the one that turns the `diagnostics` subagent into a tool called `diagnose_device`, labelled v1 in the "as-tool" example run. The command that launched it was:

```
python3 evals/run_eval.py --variant v1 --reps 2
```